**Q: I'm new to building Zoom integrations with Claude. Is there anything in the Zoom Plugin about how to work with phone call handling settings?**

Yes. The Zoom Plugin is a partner-built Claude plugin for planning, building and debugging Zoom integrations, kept in the anthropics/knowledge-work-plugins repository on GitHub. Its phone skill includes a reference file named `call-handling-patterns.md`, titled "Call Handling API Patterns", at this path:

```
partner-built/zoom-plugin/skills/phone/references/call-handling-patterns.md
```

The file describes Zoom Phone call handling API patterns. It covers the endpoint family, the supported extension targets, common subsettings, a practical implementation pattern, and "drift watchpoints", which are places where values and field names can change or disagree.